Tools that became available during summarized messages are reported one entry at a time under the Claude API's compact-2026-09-04 beta. Each entry either points to the tool, using `tool_reference`, `mcp_tool_reference` or `mcp_toolset_reference`, or includes the whole definition as it stood at the end of the compacted range, using `tool_definition`. That value goes in the entry's `tool` field, and callers return the entry unmodified. Within a `compaction` block's `tool_changes`, such an entry has the type `tool_addition`.